Lena, a data engineer at a publishing house, is planning storage for the Claude spans that her organization exports. She has been opening sample spans one by one to guess how the export is configured.

The settings can be read directly through the Claude API. Retrieve a Telemetry Destination (`GET /v1/organizations/telemetry_destinations/{destination_id}`) returns an OpenTelemetry destination, whose configuration includes what the exported spans contain. The response's `traces` object has four fields: `content_mode`, with a value such as `"metadata_only"`, the boolean `enabled`, `endpoint_url`, and `max_content_bytes`. The example response has placeholder values:

```json
"traces": {
  "content_mode": "metadata_only",
  "enabled": true,
  "endpoint_url": "endpoint_url",
  "max_content_bytes": 0
}
```

Lena should read these from inside `traces`, noting that the response also carries a separate top-level `endpoint_url`.